Someone browsing the Legal, Law or Reference docs categories of the Claude plugin marketplace can find a patent search and analytics plugin placed in all three. Its developer tier reads "Verified," a label given to plugins from developers whose identity has been verified by Anthropic. The developer in this case is Patsnap, and the listing is the Patsnap IP Plugin.